**Q: Our org's data retention is set to 14 days. Does that limit which Claude models we can call?**

It does. Retention below 30 days, like zero data retention (ZDR), causes a 400 on every request to Fable 5, 5.1 and 5.2 and to Mythos 5, 5.1 and 5.2. Claude Opus 5.6 behaves the same way unless your organization is authorized. Editing the request body won't help, because the payload isn't the cause.

You can switch to a model without the requirement, such as `claude-opus-5-5`. The other path is turning retention on, which is a choice for you to make about the organization's setting rather than a change to the request.